The paragraph in `narrative.md`, the running executive summary of a `/claude-api hillclimb` run on a Claude-powered app, ties the current winner to the changes that produced it. Naming the top variant is only half of its job; the other half is saying why in terms of what was changed. A sample sentence reads: "v4 has the best recall, but v3's prompt tightening traded a little recall for precision and nets the higher overall score". Here v3 wins, and the cause given is its prompt tightening.